Two publications, one from 2020 and one from 2026, together codify principles that redefine how organizations approach security, according to Anthropic's guide on Zero Trust for AI agents. The guide presents them as the concrete guidance that came out of rethinking perimeter-based security. The earlier one is NIST's SP 800-207 Zero Trust Architecture, and the later one is the set of Zero Trust Implementation Guides (ZIGs) from the National Security Agency (NSA).